Two kinds of system can feed investment data into a real client's meeting prep, according to the fictional Miller demo. Orion Connect, Addepar or Envestnet/Tamarac, as the portfolio platform, provides performance, drift and flows. Schwab, as custodian, is an additional place that holdings, balances and flows can come from. The data lands in the Portfolio Review of the document that `/pre-meeting` builds in the Claude for Financial Advisors plugin by Anthropic.